Most Claude API features that are ineligible for legacy zero data retention (Legacy ZDR) still accept requests, but message threads are a case where the API can refuse. Under Legacy ZDR and under the beta Enterprise Frontier Safeguards arrangement (EFS ZDR), some `/v1/messages` requests that carry `thread` are blocked. To proceed, omit `thread` and include the whole conversation in the request. The response that identifies this situation is a `400` error named `thread_unsupported_request`.